**Worked example: checking one scope against a new-office tool**

A developer is planning a tool that sets up Zoom Phone for a sub account's new office and wants to know whether Zoom's classic OAuth scope `phone:master` lists every API the tool needs. The check below uses `classic-scopes.md`, the scope reference in the partner-built Zoom plugin of Anthropic's knowledge-work-plugins repository. The grouping is the developer's own, since the file gives a flat list of API names.

*The office itself.* Create a phone site and Add a site setting are listed. So are Add a common area, Create a monitoring group, Duplicate a phone role and Add users to a directory of a site. The same administrative family covers Zoom Rooms under a Zoom Phone license, private directories, external contacts, setting templates and alert settings.

*Staff and plans.* Batch add users appears, as does Update multiple users' properties in batch. For plans, the developer finds List calling plans, Assign calling plan to a user, Assign calling plans to a common area and Assign calling plans to a Zoom Room, with Update user's calling plan and Unassign user's calling plan for later changes.

*Numbers.* Create phone numbers, Activate phone numbers and Get ported numbers details are present.

*Hardware.* The list has Add a device, List devices, Sync deskphones, List Smartphones, Add a provision template, Add a firmware update rule, List updatable firmwares and Batch update line key position and settings information.

*Emergency information.* Add an emergency service location, List emergency service locations, Get emergency service location details and List default emergency address users are all associated with the scope.

Each of the five needs maps to APIs under `phone:master`.